**Our labels are nested, with several children under one parent. One GUID for the parent should cover the family in Inference hooks, right?**

It won't. A file names only the Microsoft Purview label that was applied to it, so a document carrying a sublabel reports that sublabel, and a blocklist holding only the parent's GUID misses it. Put each sublabel's GUID on the list too. Microsoft's guide "Create and configure sensitivity labels and their policies" shows how to list them.

In Inference hooks file checks (beta, Claude Enterprise), a file frame whose `sensitivity_labels.type` is `found` includes a `labels` list of up to 16 entries. Your AI security server compares each entry's `label_id` with the GUIDs it blocks and denies the file on a match.